**Pairing session: recording tool errors in Ruby without stopping the agent**

Two developers were working on a research agent built with the beta tool runner in Anthropic's Ruby SDK. The runner executes tools for Claude, and a failed tool comes back as a tool result flagged `is_error`.

"I want a log line for every failed search, but the agent should carry on," said the first. "Which method returns the results?"

"None does in Ruby," the second answered. "Call `runner.next_message`. It runs this turn's tools and appends their results before returning, so you read `runner.params[:messages].last` in the gap before the next request."

They wrote it together, with `logger` being the application's own:

```ruby
loop do
  message = runner.next_message
  break unless message

  tool_results = runner.params[:messages].last
  if tool_results && tool_results[:role] == :user && tool_results[:content].is_a?(Array)
    tool_results[:content].each do |block|
      if block[:type] == :tool_result && block[:is_error]
        logger.error("Tool error: #{block[:content]}")
      end
    end
  end

  puts message.content
  break if message.stop_reason != :tool_use
end
```

"Why compare against `:user`?"

"Tool results are appended as a user-role message. We also confirm the content is an Array before calling `each`. These comparisons use symbols: `:user`, `:tool_result`, `:tool_use`."

"And after logging, the error still goes to Claude?"

"Yes. We only observe it, so the following request delivers it and Claude handles it. If a failure should ever be fatal, swap the log call for `raise "Tool failed: #{block[:content]}"`, and the exception stops the loop."

The first developer pointed at the two `break` statements. The second explained that the upper one covers the runner returning no message, while the lower one ends the loop once a turn finishes for any reason other than a tool call.